An engineer at a logistics company gave Claude file-editing abilities for a folder of route configuration files. The API response contained a neat request to read `routes.txt`, yet nothing had been read and nothing on disk had changed. He suspected a bug.

This is how the text editor tool on Claude Platform is meant to behave. It is a client-side tool, meaning that it runs in the developer's own environment. Claude expresses what it wants done as a `tool_use` content block, which carries a command such as `view`. The engineer's application must then do the real work: open the file or apply the edit, and return the outcome to Claude in a `tool_result` content block inside a new `user` message. Until his code performs the read and replies, Claude has not seen what `routes.txt` contains.